Anthropic's text watermark, carried by text from supported Claude models, leaves three properties of the output unchanged: its meaning, its quality and its readability. A product description or a support reply generated by a supported Claude model can carry the watermark and still say the same thing, be just as good and be just as easy to read.